**Q: How do I take an artifact off my Claude profile? Does that kill the link?**

Go to your Claude profile, open the three-dot menu on the artifact, and select "Remove from profile." That takes it off the page at claude.ai/u/your-username, but it doesn't disable the link. The artifact became public when you added it, and its link still works after removal unless you also make the artifact private. Copies that other people already made may remain as well.

Claude profiles are in beta on Ultra plans. If you've since moved to Pro or Max, you can still remove artifacts from your profile page.